**The inclusion proofs are the only thing `axt-verify` can fail on, right? I figured everything else is just a warning.**

No. Anthropic's verifier for the Access Transparency transparency log (beta) also exits `1`, a verification failure, in these cases:

- An event inside the run's window is served differently than an earlier run recorded it. That covers changed leaf bytes (the log entry rebuilt from the event), a changed index, or a missing index where one existed.
- An event remains pending, meaning its index is beyond the latest published checkpoint, 24 hours after the run first saw it.
- One activity `id` shows up at two different indices, or twice at the same index with different content, within a single run or a single `events FILE` input.

Handle each as a security finding and keep the state file and output.